**Searching the `claude-runner` log for the proxy error**

`journalctl` with the `claude-runner` unit shows the log of a Claude Code self-hosted runner on its VM. When checking that sessions don't start while the self-hosted Agent Proxy (public beta) is stopped, search the recent lines for the proxy failure text:

```bash
sudo journalctl -u claude-runner --since '5 minutes ago' | grep 'the self-hosted agent proxy at'
```

A match, along with a session that didn't start, means the check passes.